Certain header names cannot be attached to the deliveries of an Anthropic telemetry destination because they are reserved. Anything beginning with `anthropic-`, `x-forwarded-`, `proxy-` or `content-` is refused, as are names such as `user-agent`, `cookie` and `host`; these are examples, not a complete list. Writing `_` in place of `-` does not avoid the rejection, since the check treats the two alike. The rule covers `headers_wo` on `anthropic_telemetry_destination` in the Anthropic Terraform provider.